**One contract across paths, one provenance record per connection**

Keeping the tool contract identical across the three paths of the anthropics/commerce-agents repository depends, on the Managed Agents path, on reusing the registry: the description and input schema that the hosted agent sees for a tool are the registry's own. Execution is scoped by connection. A connection has a single executor from `merchant_agent.executor`, so it also has a single provenance record. Both design choices belong to merchant-mcp-server, the reference MCP server for the hosted merchant agent.